**I keep seeing "endpoint-managed" and "server-managed" in discussions of Claude Code policy. What's the difference?**

Both terms describe managed settings, the policy an organization deploys to its developers, and they differ in where the policy comes from.

Endpoint-managed settings is the collective name for MDM-delivered policy and the file-based `managed-settings.json`. The name reflects that the policy is stored on the developer's device.

Server-managed settings work the other way around: Claude Code fetches the policy. You deliver them in the claude.ai admin console or on a self-hosted Claude apps gateway. Both kinds carry the same policy keys as `settings.json`, apart from a few keys tied to particular sources.